An RBAC (role-based access control) Group comes into being in one of two ways: the identity provider provisions it, or it is created directly, such as in the organization's admin settings. The Anthropic Terraform provider, in public beta, labels the first kind `"scim"` and the second kind `"direct"`. Those are the only two available values of `source_type`, a String attribute on each item returned by the `anthropic_beta_rbac_groups` data source.